A product counsel at a consumer lending startup wants a single page that shows the widest range of what the Consumer Financial Protection Bureau has been doing. The Regulatory Source Catalog for the reg-feed-watcher skill, in the regulatory-legal plugin of Anthropic's claude-for-legal repository, names the activity log at `consumerfinance.gov/activity-log/` as the broadest single CFPB URL. Its main entry is the CFPB Newsroom:

```
https://www.consumerfinance.gov/about-us/newsroom/
```

That is an HTML page with an RSS subscription offered on it, open without authentication, and it covers rules, enforcement, circulars and the blog. The catalog adds that major CFPB rules also appear in the Federal Register, so she will meet those there too if she watches both. The URLs were verified as of May 2026.